**Opus 5.6 with browser use: which of AWS and Azure?**

On the AWS side, Claude Opus 5.6 can use the browser use tool through the Messages API on both Amazon Bedrock (bedrock-runtime) and Claude Platform on AWS. It is missing from the list for Microsoft Foundry (hosted on Azure), where the Opus models listed for the tool are Claude Opus 5.5, Claude Opus 5, and Claude Opus 4.8. An agent that drives webpages with `browser_toolset_20260801` on Azure-hosted Foundry should pick one of those three if it needs an Opus model. Watch the Foundry variant: Microsoft Foundry (hosted on Anthropic) has its own list, which does include Claude Opus 5.6.